**Q: What does `/ip-legal:takedown` read from my config?**

The takedown skill in the ip-legal plugin (Anthropic's claude-for-legal repository) loads its context from this file:

```
~/.claude/plugins/config/claude-for-legal/ip-legal/CLAUDE.md
```

It draws on four parts of that file. From `## IP practice profile` it takes copyright registrations, if there are any. Under `## Enforcement posture` it reads the `Approval matrix → DMCA takedown (ordinary)` row. The `## Outputs` heading supplies the work-product header and role. Finally, `## Who's using this` tells it the user's role, that is, whether the person is a lawyer or a non-lawyer. The skill also checks `## Matter workspaces` in the same practice-level file to decide whether matter handling applies.